Each support ticket sends a customer support coordinator through four places: the issue tracker, the company's internal documents, the sales records and a database. She would like answers to arrive in the team chat instead. Anthropic's case study on CodeWords, Agemo's Claude-powered automation platform, describes a complex automation of this shape that the product can build. It is a multi-source knowledge aggregator, an automation that combines data from several systems. In the case study's example, it draws on Jira, internal documentation, Salesforce and Supabase to answer support tickets directly in Slack. The study lists this among the complex use cases that non-technical users were enabled to create, and on CodeWords such automations are built through conversation.